**What does a full, valid response look like for an MCP tool with an object output schema?**

Take `get_weather_data` under the Model Context Protocol (MCP) specification version 2026-07-28. Its `outputSchema` is an object that requires `temperature` (a number), `conditions` (a string) and `humidity` (a number). This JSON-RPC response is valid for it:

```json
{
  "jsonrpc": "2.0",
  "id": 5,
  "result": {
    "resultType": "complete",
    "content": [
      {
        "type": "text",
        "text": "{\"temperature\": 22.5, \"conditions\": \"Partly cloudy\", \"humidity\": 65}"
      }
    ],
    "structuredContent": {
      "temperature": 22.5,
      "conditions": "Partly cloudy",
      "humidity": 65
    }
  }
}
```

The `structuredContent` object has all three required properties. The text item in `content` repeats the same data as serialized JSON, which tools returning structured content SHOULD do for backwards compatibility.